**Researching, writing and localizing content in Claude Code**

Topic research and the generation of SEO-optimized articles (SEO meaning search engine optimization) are covered by a pair of commands in the SearchFit SEO plugin, according to its page in the Claude plugin marketplace. That pair is `/create-topic` and `/create-content`. For localizing content into multiple languages, the same plugin offers a separate command, `/translate-content`.

```
/create-topic
/create-content
```

```
/translate-content
```